**Which integrations does corporate-legal ship with?**

Three: Slack, Google Drive and Box. In Anthropic's Corporate Counsel Plugin (`corporate-legal`, part of the claude-for-legal repository), the Slack integration searches messages, reads channels and finds discussions. The Google Drive integration searches, reads and fetches documents. Box covers data room and document management. The plugin's prerequisites add a condition: these integrations require MCP servers configured in your environment, through `.mcp.json` at the repo or user level, and those servers are not bundled with the plugin. Without them, the plugin falls back to file output, writing drafts locally instead of posting them to a channel and saving tracker files to disk.